**The "Compacted while idle" line in Claude Code**

"Compacted while idle" is the start of a line that Claude Code prints in the terminal after it has compacted (summarized) a long conversation that was left idle. In full, the line reads:

```
Compacted while idle, before the prompt cache expired
```

It tells the user that the summary was made during their absence, ahead of the one-hour prompt cache expiry. By default this happens to conversations of 200K tokens or more after about 54 minutes idle.